**Oversized command output and missing files in code execution**

Suppose Claude tries to view or edit a file that doesn't exist in the sandbox of the Claude API code execution tool. The text editor sub-tool then returns the `error_code` value `file_not_found`, which is specific to that sub-tool. The Bash sub-tool has a specific failure of its own: a shell command whose output goes over the maximum size produces `output_file_too_large`. These two codes sit alongside the errors common to both sub-tools, such as `unavailable` and `too_many_requests`.